# Decision guide: choosing a Notification matcher in Claude Code

A `Notification` hook in Claude Code filters on notification type. Start from what you want to hear about.

**Everything.** Omit the matcher. Hooks fire regardless of `preferredNotifChannel`, including the value `notifications_disabled`, because that setting governs only how you are alerted.

**Sign-in results.** Match `auth_success` for completed authentication. Add `auth_storage_failure` (v2.1.288 or later) to catch a claude.ai sign-in from a terminal session that completed but whose new credentials Claude Code couldn't save to its credential storage. It replaces `auth_success` in that case, so a hook on `auth_success` alone misses it.

**An MCP server wants something from you.** Such a request is an elicitation. `elicitation_dialog` covers a form and `elicitation_url_dialog` covers a request to open a browser URL. Each fires once you haven't typed for about six seconds.

**An elicitation was answered or finished.** `elicitation_response` fires when a response goes back to the server. `elicitation_complete` fires when the server reports that a URL-mode elicitation is complete.

**A background session is blocked.** Match `agent_needs_input`, which fires when the session starts waiting on your input while agent view is open in a terminal. Expect two more triggers in terminal sessions, each after about six seconds without typing: an agent team teammate's terminal setup question (from v2.1.248) and auto mode's notice about classifier request charges.

**A background session ended.** `agent_completed` reports both finishing and failing, but only while agent view is open in a terminal.

**A mod has a message.** A mod is a plugin whose hooks are JavaScript functions running in Claude Code's process. When it calls `$.ui.notify`, `plugin_notification` fires, with `title` defaulting to the mod's name if the mod set none.